An insurance broker's support lead says that callers often can't describe which box on a quote form confuses them, and agents can't easily point at the right one either. With the Zoom Cobrowse SDK, both people can draw on the shared screen. The zoom-cobrowse-sdk skill in the partner-built Zoom plugin (anthropics/knowledge-work-plugins) shows two separate settings for this: `allowAgentAnnotation: true` lets the agent draw, and `allowCustomerAnnotation: true` lets the customer draw.

```javascript
const settings = {
  allowAgentAnnotation: true,      // Agent can draw
  allowCustomerAnnotation: true    // Customer can draw
};
```

The broker's developer passes this `settings` object to `ZoomCobrowseSDK.init(settings, callback)` on the customer page. With both set to `true`, a caller can mark the confusing box and the agent can mark where to type next.